**Sending a reminder that applies to a single turn**

An agent harness sometimes needs to tell Claude something relevant to one turn only. Injecting the text and stripping it later rewrites history. On preserved-thinking models (for example Claude Fable 5.1 or Opus 5.5), the Claude API checks each `thinking` block against the conversation that produced it, so that rewrite costs the reasoning after it. The append-only solution is a turn-scoped system message, placed after the relevant `tool_result` message and enabled by the beta `mid-conversation-system-clear-at-2026-08-21`:

```json
{"role": "system", "clear_at": "next_user_message", "content": "That output was truncated; do not treat it as complete."}
```